A custom role on a Claude Enterprise plan is a set of permissions that defines which features members can access. Each permission grants or restricts a specific capability, such as chat, Claude Cowork, unified Claude, Claude Code, or web search. The same role also covers the connectors that the organization has added, for example Slack or Google Drive. These permissions take effect only for members whose role is set to "Custom."